Claude Haiku 5.5, the current Haiku model, differs from the legacy Claude Haiku 4.5 in several specifications. It has a 1M-token context window against 200K, and 128K max output against 64K. Input / output pricing starts from $0.10 / $0.50 per million tokens, where Haiku 4.5 charges $1 / $5. Haiku 5.5 uses adaptive thinking, in which the model decides how much to think, in place of manual extended thinking. Its default effort on the Claude API is `medium`, and its reliable knowledge cutoff is June 2026.